**Q: I saw an Adobe Journey Optimizer plugin in the Claude marketplace. I'm new to this, so what would it actually let me do?**

The Adobe Journey Optimizer plugin, listed in the Claude marketplace on claude.com, lets you work with Adobe Journey Optimizer (AJO for short) directly from Claude. Its listing names three activities: inspecting, summarizing and troubleshooting. They apply to four kinds of AJO objects: journeys, campaigns, offers and channel configurations. The listing's tagline puts it as "Understand and troubleshoot your Journeys and Campaigns." You could, for example, ask Claude to summarize a campaign or to look into a problem with a journey. The listing also notes that the AJO MCP server is in beta.